While reviewing a pull request for a ski-resort booking assistant, a lead developer notices a change that swaps the model for certain conversations. The assistant is configured to run its inference in a fixed geography, and she asks whether that setting survives the swap.

In Managed Agents on Claude Platform, that pin is `inference_geo`, a field of the agent's `model` object. A `model` override in `agent_with_overrides` replaces the object in full for that session, so an override omitting `inference_geo` clears the pin and the session follows the workspace's default inference geo. An `inference_geo` placed inside the override is applied, so the change should restate it. In the Python SDK, with `geo` holding the value:

```python
session = client.beta.sessions.create(
    agent={
        "type": "agent_with_overrides",
        "id": agent.id,
        "model": {"id": "claude-opus-5-6", "inference_geo": geo},
    },
    environment_id=environment_id,
)
```

The overridden value is validated against the workspace's `allowed_inference_geos` at session create.